# Decision guide: which token authorizes a Zoom meeting join

The `zoom-meeting-sdk-windows` skill, in the partner-built Zoom plugin of anthropics/knowledge-work-plugins, states an authentication requirement for apps built on the Zoom Meeting SDK. Beginning March 2, 2026, apps joining meetings outside their account must be authorized. The questions below lead to a token and to the field that carries it in JoinParam, the set of parameters used for the join.

**Does the app join meetings outside its own account?** The requirement is stated for that case. If the answer is yes, the app uses one of three tokens: an App Privilege Token (OBF), a ZAK token or an On Behalf Token.

**Is the app a bot?** For bots, the skill recommends the App Privilege Token, also called OBF. Its field in JoinParam is `app_privilege_token`.

**Will the app use a Zoom Access Key?** ZAK stands for Zoom Access Key. This token is another accepted option, and it goes in `userZAK`.

**Does the app fall under a specific use case?** The skill describes the On Behalf Token as meant for specific use cases. It is supplied through `onBehalfToken`.

| Token | JoinParam field | The skill's description |
|---|---|---|
| App Privilege Token (OBF) | `app_privilege_token` | Recommended for bots |
| ZAK token | `userZAK` | Zoom Access Key |
| On Behalf Token | `onBehalfToken` | For specific use cases |

The skill lists the App Privilege Token (OBF) and the On Behalf Token as separate options, each with its own field.